`ant beta:worker poll --on-work` does not define `ANTHROPIC_WORK_SECRET` for the script that it spawns to handle a self-hosted Claude Managed Agents work item. The script receives the work item as JSON on stdin, and the per-session credential sits in that JSON's `secret` field, so the script extracts it:

```bash
ANTHROPIC_WORK_SECRET="$(jq -r '.secret // empty')"
```

It then passes the value into the sandbox for that session, and only that sandbox. Keep the extracted secret out of all logs.